**When a project has AGENTS.md but no CLAUDE.md**

Claude Code falls back to `AGENTS.md` for a project lacking its own instruction files, putting those files in the place and manner `CLAUDE.md` would get. Along the path from root to working directory, every `AGENTS.md` and every `.claude/AGENTS.md` is included. Reading a file in a subdirectory with `Read` also brings in that subdirectory's `AGENTS.md`, except where a `CLAUDE.md` there claims it. This fallback is the `claude-md-or-agents-md` mode, which the built-in agents-md plugin uses by default for its `instructionFiles` option.